**Getting `mcpdo` guidance into a coding agent's project**

A project's `CLAUDE.md` or `AGENTS.md` can carry a ready-made block about using the experimental MCP Inspector client `mcpdo`. You get that block with the `--instructions` flag and append it to the file. If you need the location of the installable agent skill file, use `--skill-path`. With no flag, the output is the agent guide itself. All three outputs come from one subcommand, `agent-help`:

```bash
mcpdo agent-help --instructions
```